An endpoint's event type subscriptions in Claude Managed Agents (beta) webhooks are evaluated at the moment an event is emitted. Only endpoints subscribed to that type right then are sent the event. When none is, the event is never delivered to anyone, and a subscription added afterward doesn't backfill it. Subscribe to a type such as `vault_credential.refresh_failed` ahead of the time you need it.